An opposing lawyer's letter leans on a state-court case that Daniel, litigation counsel at a regional bank, has never heard of. He has Claude triage the letter with `/demand-received`, a skill in the litigation-legal plugin of Anthropic's claude-for-legal repository, and the research query for that case comes back nearly empty.

The skill's "No silent supplement" rule governs this moment. When a demand cites rules, cases or statutes that require verification, and a query to the configured legal research tool (Westlaw, CourtListener, Trellis, Descrybe or a firm platform) returns few or no results for an authority, the skill tells Claude to report what was found and stop. Claude is told not to fill the gap from web search or model knowledge without asking. The skill gives its reason directly: "A lawyer decides whether to accept lower-confidence sources; the skill does not decide for them."